**`Ctrl+L` in Claude Code**

`Ctrl+L` was changed in Claude Code 2.1.83 (March 25, 2026) to clear the screen and force a full redraw. It was the recommended way to recover when Cmd+K left the interface partially blank. Clearing the text typed into the prompt was a separate job, handled by `Ctrl+U` or by pressing Esc twice.